Before declaring GitHub as a trusted token signer for an aquarium's feeding-schedule assistant, a developer checks whether a colleague did so already. The answer decides the next step with the Anthropic Terraform provider.

If the organization has no GitHub Actions issuer, this resource creates one, and its signing keys come from OIDC discovery:

```hcl
resource "anthropic_federation_issuer" "github" {
  name       = "github-actions"
  issuer_url = "https://token.actions.githubusercontent.com"
}
```

If one exists, the developer doesn't create another. The existing issuer is imported into Terraform, with `name` set to the name that it already carries. One more check follows: when that issuer backs a federation rule with the `org:admin` scope, every later change to the issuer is made in the Claude Console.